A developer looking for Claude Code training on Claude Academy has two courses named for the product to pick from, and either choice includes one quiz and a completion badge. The longer option, 12 lessons over 1.5 hr in the "Start your journey" group, is "Claude Code 101". The shorter one, 9 lessons in 1 hr within the "Learn the products" group, is "Claude Code in action".